**Forgot to attach a vault when I started my session. How do I add it now?**

You can't add it to that session. In Claude Managed Agents, `vault_ids`, the vault references that supply MCP credentials, is create-only. Vaults have to be attached in the call that creates the session, so the fix is a new session created with `vault_ids` set.

The SDK can mislead you here, because its session update method does expose a `vault_ids` parameter. The API rejects it with "Not yet supported".

Plan for this if you expect to add MCP servers later. `sessions.update()` can change `mcp_servers` on an `idle` session, but any vault that those servers depend on must already have been attached at creation.